At a regional accounting office, help desk technician Dana has a habit: whenever a colleague's company plugins fail to show up, she fixes something on the machine, has them quit the app mid-task, relaunches it, and waits to see whether it worked.

Claude Desktop on 3P makes the relaunch unnecessary. The plugins come from a plugin marketplace, a `marketplace.json` catalog that the organization hosts in a git repository or over HTTPS. When a marketplace fails to load, Claude Desktop shows the reason in a banner on the **Plugins** page, so Dana can read the cause there before changing anything.

Once she has fixed the cause on the device, such as a git setting or a missing git sign-in, she clicks **Retry** in that banner. The marketplace's plugins then appear on the **Plugins** page without an app restart.